**`--web`, `--cli`, and `--tui` in `mcp-inspector`**

`--web`, `--cli`, and `--tui` are the mode flags of the `mcp-inspector` launcher, the binary of the Model Context Protocol (MCP) Inspector. Each selects the client of the same name. With none of them on the command line, the launcher behaves as if `--web` had been given. Only one is allowed per invocation, and passing two or three fails with this message:

```text
Specify at most one of --web, --cli, or --tui.
```